**Why the same room appears twice in an MCP Inspector result**

Calling `find_available_rooms` in the MCP Inspector, on a server built with the MCP Python SDK, finds one room, yet its details show up twice:

```json
{
  "content": [
    {
      "type": "text",
      "text": "{\"available_rooms\":[{\"id\":3,\"name\":\"Room 215\",\"seats\":12}]}"
    }
  ],
  "structuredContent": {
    "available_rooms": [
      {
        "id": 3,
        "name": "Room 215",
        "seats": 12
      }
    ]
  },
  "isError": false
}
```

The repetition comes from the SDK. Some apps read only one field, so a text version of the JSON goes into `content`, while the JSON itself sits in `structuredContent`. To confirm that the call succeeded, look for `"isError": false`.